**Finance asked me how we processed 10 million input tokens in a minute on the Claude API when our limit says 2,000,000 ITPM. Is that a metering bug, and do we pay for the extra?**

That result is expected if about 80 percent of your input came from the prompt cache. The default input tokens per minute (ITPM) limit ignores tokens read from the cache. At an 80 percent cache hit rate, 10,000,000 total input tokens split into 2M uncached tokens, which fill the 2,000,000 limit, and 8M cached tokens, which don't count. Caching increased your real throughput with no limit increase.

You do pay for those 8M tokens. They are billed at the cache read rate, a fraction of the base input price, and that rate differs by model.